Lucía maintains a documentation pipeline driven by Claude. Some tool requests are nearly right but need a small correction, and so far she has been refusing them and waiting for a second attempt.

With the Python Agent SDK she can approve and correct in one step. Her `can_use_tool` permission callback allows a call by returning the dataclass `PermissionResultAllow`. Its `behavior` field must be `"allow"`, which is the default, so she can leave it alone. The optional `updated_input` dict is used instead of the tool's original input. The optional `updated_permissions` list holds `PermissionUpdate` objects to apply. Both default to `None`, so a bare `PermissionResultAllow()` approves the call as it stands. Here `correct` is her own function that returns a dict.

```python
async def can_use_tool(tool_name, input_data, context):
    fixed = correct(tool_name, input_data)
    return PermissionResultAllow(updated_input=fixed)
```